**Troubleshooting: checking a Claude Code GitHub Actions run on Amazon Bedrock or Microsoft Foundry**

**The run fails with an authentication error.** The usual cause is a misconfigured OpenID Connect (OIDC) setup. A cloud-provider workflow for the Claude Code GitHub Action obtains short-lived cloud credentials by exchanging an OIDC token, and GitHub requires the `id-token: write` permission to issue that token. Open the workflow file, for example `.github/workflows/claude.yml`, and compare it with the permissions in the example workflows:

```yaml
permissions:
  contents: write
  pull-requests: write
  issues: write
  id-token: write
```

Also confirm that the repository condition in the cloud trust configuration matches your repository exactly, and that the secret names in the workflow match the ones you added.

**You use Foundry and can't find where credentials reach Claude Code.** No input carries them. The `azure/login` step signs in with the workflow's OIDC token, and Claude Code then obtains the credentials from the Azure default credential chain.

**You need to verify the model ID.** The rule for the `--model` value in `claude_args` differs by provider.

On Amazon Bedrock, the ID begins with a cross-region inference profile prefix:

```yaml
claude_args: '--model us.anthropic.claude-sonnet-4-6'
```

Here the prefix is `us.`. Use the prefix for the region group in which your account was granted model access. A cross-region inference profile needs access granted in every region of its group.

On Microsoft Foundry, the ID must correspond to a Claude deployment in your Foundry resource:

```yaml
claude_args: '--model claude-sonnet-5'
```

Keep `claude-sonnet-5` only if the resource has a matching deployment. Otherwise substitute an ID that matches one of your deployments.